"Raw Video Capture" is a Windows Video SDK example included in the partner-built Zoom plugin in Anthropic's knowledge-work-plugins GitHub repository. It gives C++ code for capturing raw YUV420 video frames from the Zoom Video SDK so that an application can run custom processing on them. The file sits at `partner-built/zoom-plugin/skills/video-sdk/windows/examples/raw-video-capture.md`. The Zoom plugin that contains it is a Claude plugin for planning, building and debugging Zoom integrations.